**How to list deployment runs in the Claude API beta**

A developer who wants a list of deployment runs, and not one particular run, sends a GET request to the collection path for that resource in the Claude API beta:

```
GET /v1/deployment_runs
```

Runs of a Managed Agents deployment are started either by the deployment's cron schedule or manually. The operation that lists them is named List Deployment Runs, and it is documented among the beta endpoints under the heading Deployment Runs.